A media group with several linked organizations runs one nightly exporter for all of them. One subsidiary's transcripts fail again and again, and the on-call engineer has been halting the whole job each time.

That subsidiary uses a customer-managed encryption key, and the Claude Compliance API's messages endpoint for local sessions, which run on users' machines, keeps answering with the 503 "Captured content is temporarily unavailable. Try again shortly." When this body recurs for such an organization, treat it as persistent. The exporter should stop walking that organization's transcripts, and someone should check the key's status in the key management service.

A full halt is unnecessary. Transcripts belonging to the other linked organizations are unaffected, and session metadata is unaffected everywhere, including in the subsidiary with the key problem. The job can carry on with all of that work.